A product manager for a music royalties tool asks her developer a question: the team has collected recording contracts with expert-corrected summaries, so what will training on them actually change? She assumes it amounts to pasting the examples into a longer prompt.

Fine-tuning Claude works at a different level. Performing it means retraining the model on the curated dataset, which adjusts the model's weights and parameters. The purpose of that retraining is to help Claude adapt better to the specific requirements of a legal domain, here music licensing, and to improve its ability to summarize documents according to the team's own standards. This is the third of four steps, coming after errors are identified and the dataset is curated, and before iterative improvement. The developer also needs to plan for Amazon Bedrock, because Claude fine-tuning is currently available there only.